**The upgrade procedure's place in a Claude Enterprise MCP tunnel release**

The upgrade procedure, titled "Upgrade to a new release", is the entry point whenever a Claude Enterprise MCP tunnel moves to a new release. It does two jobs: it verifies the release and it prepares the release. Once those are done, it hands the operator over to the ordinary apply-a-change steps, which deploy to the running tunnel stack with Helm, Argo CD, `kubectl apply` (including Kustomize) or Docker Compose.